To trace which credential was added or archived in a vault (a workspace-scoped store for agent credentials on the Claude API platform), check two fields of the activity in the Compliance API feed at `GET /v1/compliance/activities`. The credential, with an ID like "vcrd_01HX...", is in `credential_id`; its vault, with an ID like "vlt_01HX...", is in `vault_id`. A `workspace_id` may be present as well. These fields apply to `platform_vault_credential_archived` and `platform_vault_credential_created`.

```json
{
  "type": "platform_vault_credential_archived",
  "credential_id": "vcrd_01HX...",
  "vault_id": "vlt_01HX...",
  "workspace_id": "wrkspc_01HX..."
}
```